**Q: I only just realized my university manages the data in my Claude for Education account. Surely nobody tells users about this up front?**

Users are told at the start. The details about data access and control for a Claude for Education account are shared with you when the account is set up. As a refresher, the Primary Owner designated by your university's organization manages the account and all associated data, and can remove your access if necessary. Primary Owner Data Exports, Audit Log, and Thumbs Feedback are disabled by default, and the Primary Owner has to contact Anthropic support to request and enable access. For anything you missed during setup, contact your university's administrator.